**Worked Example: An Earnings Preview with Bigdata.com in Claude**

Suppose an analyst has added Bigdata.com from the Claude marketplace and wants a preview of one company's upcoming earnings. The steps below pair capabilities that the Bigdata.com listing describes with the tools whose names correspond to them.

1. **Check the date.** Bigdata.com lets users check the earnings calendar, and its tool list includes `bigdata_events_calendar`.

2. **Ask about the company.** According to the listing, a user who asks about a company gets the filings, transcripts and estimates that matter, "ranked, cited and collapsed into one answer." The listing puts the benefit this way: "Read every 10-K so you don’t have to." Its search tool is `bigdata_search`, and its entity and security tools are `find_entities`, `find_securities` and `get_securities`.

3. **Pull a tearsheet.** A tearsheet is a summary sheet on a single subject. Users can pull company, ETF, country and market tearsheets, matching `bigdata_company_tearsheet`, `bigdata_etf_tearsheet`, `bigdata_country_tearsheet` and `bigdata_market_tearsheet`. Two further tearsheet tools are listed, `bigdata_portfolio_tearsheet` and `bigdata_sentiment_tearsheet`. For this preview the company tearsheet is the natural starting point.

4. **Find other names to look at.** Bigdata.com can screen names by sector or metric, and the screening tool on its list is `bigdata_screen_companies`. The analyst could screen the company's sector to see which other names belong in the preview.